A developer-experience lead set up a form where colleagues can rate the team's automated assistant. A month later it has three entries, and he has too little to act on.

Warp's team, sharing tips for self-improving agents on claude.com on August 26, 2026, recommends making feedback effortless to give. Capture it where people already work, such as comments left directly on a PR or an issue, and make the capture automatic, with no extra submission step. The reason is that Warp's loop depends on human reactions to refine the skill, the file containing the agent's instructions. "Low friction is what keeps signal flowing," says Warp founder Zach Lloyd. "If you make it too hard you're not going to get the feedback and you're not going to be able to improve the skill."